A review of a veterinary group's analytics setup left Amara with a to-do list: one event wrongly treated as a result, an ad account that was never connected, and a retention setting to change. She wants these repaired, but she wants to sign off on each edit separately.

In the Claude marketplace plugin Google Analytics Skills by PaidSync.ai, the `ga4-tracking-fix` skill handles this step. It fixes Google Analytics 4 (GA4) setup problems found in an audit, and its listing says it does so one approved change at a time. The fixes it names include marking or unmarking key events, registering custom dimensions, linking Google Ads, setting data retention and adjusting enhanced measurement.

Amara's three items match unmarking a key event, linking Google Ads and setting data retention. Each is its own change, and the skill asks for her approval before making it.